**Q: An OpenShell network rule listing only `/usr/bin/bash` means curl can never use it, yes?**

No. In OpenShell 0.1.2 a process may use a rule's endpoints when it, or any ancestor, is a listed binary, even with `require_binary_identity:true`. The openshell-policy reference in claude-quickstarts tested that rule. curl connected as bash's child and as a grandchild through `sh`, but was denied when run directly, under `sh` alone, or after bash `exec`ed it:

```
bash -c 'curl ...; true'   # child of bash: allowed
bash -c 'curl ...'         # bash execs the lone command: denied
```

So the `claude_managed_agents` rule's routes serve the agent's shell as well as `ant`. Containment proofs still hold, because both sides of a proof read `binaries` the same way.